The trade-study-report skill in the Claude for Manufacturing plugin warns about ranked tables in which two rows differ inside their own noise floor, meaning by less than the precision of the underlying scores. It describes such a table as "technically ordered and practically meaningless." The skill adds that presenting the result as a clean win is worse than saying it is a toss-up.